Can the people using your Claude-based product direct or prompt the model? The answer decides where you start. If they can't, first find out whether you need the terms. If yours is a promptable offering, you have to accept terms and work out which customers qualify before extending the arrangement to them. That arrangement is zero data retention (ZDR) for end customers, meaning your company's customers, and it is open to some companies on certain models.